**Q: Which model IDs can I put behind an agent in Claude Managed Agents? Only the newest Opus?**

The choice is much wider. Claude Managed Agents (beta) supports 20 models, grouped here by family:

- Fable: `claude-fable-5-2`, `claude-fable-5-1`, `claude-fable-5`
- Mythos: `claude-mythos-5-2`, `claude-mythos-5-1`, `claude-mythos-5`, `claude-mythos-preview`
- Opus: `claude-opus-5-6`, `claude-opus-5-5`, `claude-opus-5`, `claude-opus-4-8`, `claude-opus-4-7`, `claude-opus-4-6`, `claude-opus-4-5-20251101`
- Sonnet: `claude-sonnet-5-6`, `claude-sonnet-5-5`, `claude-sonnet-5`, `claude-sonnet-4-6`
- Haiku: `claude-haiku-5-5`, `claude-haiku-4-5-20251001`

Two of the IDs carry a date suffix, `claude-opus-4-5-20251101` and `claude-haiku-4-5-20251001`. The ID you pick goes in the agent's required `model` field, either as a plain string or as the `id` of a model object.